`from_path` and `from_bytes` are the two constructors of `Upload`, the Anthropic Rust SDK type that describes a file to be sent to the Files API. `Upload::from_path("report.pdf")` is for a file on disk. `Upload::from_bytes(bytes, "report.pdf")` is for data already in memory and takes the bytes together with a file name. Whichever constructor is used, the media type is set with the same `.content_type(...)` call, and the result goes to `client.files().upload(...)`.

```rust
use anthropic::Upload;

let upload = Upload::from_path("report.pdf").await?.content_type("application/pdf");
let file = client.files().upload(upload).await?;
```